**Shuffled tool lists are safe for earlier thinking**

A harness might list its tools in one order on the first request and in another order on the next. Provided the set of tools and each definition stay identical, thinking blocks that Claude Fable 5.1 produced earlier remain valid. The rearrangement alone gives the Claude API no reason to report `tool_set_changed` or `tool_schema_changed`. Reordering is an accepted difference in the prefix check, the preserved-thinking test for edits to the conversation ahead of a thinking block.